Someone who practices only trademark and copyright is spared setup questions about patent, trade secret and open source work, because unpracticed areas are skipped. Several areas, or all five, can sit in one configuration side by side; if pasted material leaves the relevant area unclear, the skill in use asks the user which one is meant. This behavior follows from the practice area mix question, posed early in setup by the IP Counsel Plugin (`ip-legal`) in Anthropic's claude-for-legal repository.